# Test plan: fixtures for an advisor result parser

Any parser for the Claude API advisor tool (beta), in which an executor model consults an advisor model mid-generation, needs three kinds of fixture. The outer block is `advisor_tool_result` in every case, so the fixtures below show only its `content`, the discriminated union that the parser must switch on. String payloads are placeholders.

**Fixture A: plaintext advice**, as an advisor such as Claude Opus 4.8 returns it.

```json
{"type": "advisor_result", "text": "Migrate the schema first.", "stop_reason": "max_tokens"}
```

Expect the parser to expose `text` and `stop_reason`. The value `max_tokens` appears when the advisor hits the tool definition's optional `max_tokens` cap.

**Fixture B: encrypted advice.**

```json
{"type": "advisor_redacted_result", "encrypted_content": "...", "stop_reason": "max_tokens"}
```

This shape comes from Claude Haiku 5.5, Sonnet 5.5, Sonnet 5.6, Opus 5, Opus 5.5, Opus 5.6, Fable 5, Fable 5.1, Fable 5.2, Mythos 5, Mythos 5.1 and Mythos 5.2. The fixture exposes parsers that read `.text` unconditionally, which come away empty with an advisor like Opus 5.6. Assert that the parser reports a completed consultation, makes no attempt to display the payload, and leaves the block intact. Encrypted content cannot be read by the developer, only replayed in later turns.

**Fixture C: failed consultation.**

```json
{"type": "advisor_tool_result_error", "error_code": "overloaded"}
```

Parameterize this test over all seven codes: `overloaded`, `unavailable`, `too_many_requests`, `prompt_too_long`, `execution_time_exceeded`, `model_not_found` and `max_uses_exceeded`. The field to read here is `error_code`.

**Cross-check.** Wrap A, B and C in blocks of type `advisor_tool_result` and assert three different outcomes. A parser that dispatches on the block type alone treats them identically and fails this test.